A `fallback` block can appear in `message.content` when a Claude API request uses server-side refusal fallbacks (beta `server-side-fallback-2026-07-01`). In the beta Rust SDK it is identified with this test:

```rust
block.kind() == "fallback"
```

Thinking and tool calls positioned before that block came from the model that refused. Remove them from `message.content` before calling `tool_uses()` or `add_message()`. The `fallback` block itself must be kept.